**How to set up a scheduled routine in Claude Code**

A routine is a Claude Code automation that is configured once and then runs without further prompting. A scheduled routine is the kind that runs on a fixed cadence. The steps below reflect the feature as launched in research preview on April 14, 2026.

1. **Check eligibility.** At launch, routines were available to Claude Code users on Pro, Max, Ultra, Team and Enterprise plans, provided that Claude Code on the web was enabled.

2. **Open a starting point.** Go to claude.ai/code, or type this command in the CLI:

```
/schedule
```

Anyone who was already using `/schedule` in the CLI found that those tasks had become scheduled routines with the launch.

3. **Write the prompt and choose the cadence.** A scheduled routine takes a prompt and a cadence, which can be hourly, nightly or weekly.

4. **Leave it to run.** The routine executes on Claude Code's web infrastructure, so the laptop does not need to stay open.

**Two jobs that early users scheduled**

Anthropic reported two common patterns among early users who created scheduled routines. The first, backlog management, runs nightly: the routine triages new issues, labels and assigns them, and posts a summary to Slack. The second, docs drift, runs weekly. It scans merged PRs, flags docs that reference changed APIs, and opens PRs to update them.